Days without a person's comment or review, and without a push from anyone except Claude Code's PR Steward itself, lead PR Steward to stop watching a GitHub pull request. The length of that stretch is the number shown in its comment, where it fills in `<N>` in `for <N> days no person has commented or reviewed here`. Either a `@claude steward` comment or the `claude-pr-steward-watching` label brings it back.